The `anthropic_beta_bedrock_agent` data source, part of the public beta Anthropic Terraform provider, retrieves a Managed Agents agent on Amazon Bedrock and exposes it through sixteen read-only attributes. In alphabetical order they are `archived_at`, `created_at`, `created_by`, `description`, `execution_identity`, `id`, `mcp_servers`, `metadata`, `model`, `multiagent`, `name`, `resource_arn`, `skills`, `system`, `tools` and `updated_at`.

```hcl
data "anthropic_beta_bedrock_agent" "example" {
  agent_id = "<agent ID>"
}

output "agent_name" {
  value = data.anthropic_beta_bedrock_agent.example.name
}
```